**Return types of `errorCode()`, `type()`, `error_code` and `type`**

`errorCode()` and `type()` on an error from the Claude API Java SDK each return an `Optional`. The Ruby SDK's counterparts, `error_code` and `type`, are symbols. The type is the error's category, such as `rate_limit_error`. The code names one specific cause within a type, and only some errors have one.

```java
try {
    // Claude API call
} catch (AnthropicServiceException e) {
    if (e.errorCode().isPresent()) {
        // the error names a specific cause
    }
}
```